**Logging how each overnight job ended**

Priya runs a nightly script that has Claude tidy her team's changelog. She wants one log line per run with duration, turn count and cost, and she has been timing it with her own stopwatch code.

The Python Agent SDK (`claude-agent-sdk`) already reports this in `ResultMessage`, the final result message, a dataclass that carries cost and usage information. Six fields are always there: `subtype`, `duration_ms`, `duration_api_ms`, `is_error`, `num_turns` and `session_id`. The rest default to `None`: `stop_reason`, `total_cost_usd`, `usage`, `result`, `structured_output`, `model_usage`, `permission_denials`, `deferred_tool_use`, `errors`, `api_error_status`, `uuid`, `terminal_reason` and `origin`. Her logger can read the first six directly but has to allow for `None` in the others.

```python
def log_run(msg):  # msg is a ResultMessage
    cost = msg.total_cost_usd if msg.total_cost_usd is not None else "n/a"
    print(msg.session_id, msg.subtype, msg.duration_ms, msg.num_turns, cost)
```